Orders have been leaving late, and a warehouse supervisor at a pet-food supplier needs to understand why. He also wants to check whether a popular item is available and see how a recent transaction affected stock. His records are in NetSuite, and he is looking for the Claude skill that covers this territory.

In the NetSuite SuiteSkills plugin, which the Claude marketplace lists, that skill is `netsuite-suiteskills-operations`. It is used for Inventory and Operations, and the work it names includes Fulfillment performance insights, Inventory Exceptions Review, Transaction Inventory Impact, Inventory movement insights and NetSuite Inventory Availability Lookup.

For the late orders, the relevant name is Fulfillment performance insights. NetSuite Inventory Availability Lookup matches his question about the popular item, and Transaction Inventory Impact matches his question about the transaction.